The Teams endpoints of Zoom Revenue Accelerator, such as Create Team, Get Team Detail and Delete Team, share one trait in the Zoom plugin's granular-scopes reference: each lists a single OAuth scope ending in `:admin`. None has a user-level form without a suffix, and none has a `:master` form. Examples are `zra:write:team:admin` and `zra:read:team:admin`. The reference is part of the plugin's OAuth skill in Anthropic's knowledge-work-plugins repository.